# Planning memo: three Claude API pipelines, three different answers

Our retail team asked to "speed up" all of its Claude API pipelines. They carry different traffic, so each was considered separately.

**Archive tagging.** This pipeline labels old product listings, and nobody waits on the result. Latency work is the wrong approach for it. We are moving it to cost optimization and looking at Batch Processing.

**Morning catalog refresh.** This job has to finish sooner, before the merchandisers start work. Two levers fit: running independent tasks concurrently, and packing several items into one request. With concurrency, rate limits become the bound on speed. Packing changes what the model reads, so the packed version must pass the eval before we keep it.

**Live supplier report.** An analyst waits while an agent checks pricing, stock and reviews one after another, although the three checks don't depend on each other. We propose subagents running side by side, each given its own model and effort. The budget should allow for higher cost, because each subagent reads its own context. We also can't count on prompt cache savings among them: requests sent together don't share a cache.

**The model question.** The stock check may use a larger model than it needs. We will sweep model and effort together on the eval, trying combinations of the two settings and scoring each. We make no promise in advance, because a faster model isn't automatically a faster task. Changing models is also a migration and should be scheduled as one.

**Reporting.** The refresh and the report get separate before-and-after timings, since one blended number would mislead. A difference inside the run-to-run noise will be reported as "can't tell".